**What does Delight.ai get from Amazon Bedrock, and why bother running Claude through two providers?**

Clara Park, a software engineer on Sendbird's AI/ML team, listed four things Bedrock gives Delight.ai: additional enterprise-ready infrastructure, regional flexibility, compliance alignment for some customers, and another capacity path for reliability.

Delight.ai runs Claude through both Bedrock and the direct Anthropic API, and Park said this improves reliability in two ways. One is provider-level redundancy, meaning that a slowdown or throttling event on one route doesn't automatically reach the customer. The other is more regional and infrastructure flexibility than the company would have on a single path.